**Shared request builder adds `top_p` and `top_k` everywhere. Fine for Claude Haiku 5.5?**

*Our wrapper has stamped `temperature`, `top_p` and `top_k` on every Messages API call for years. I'd rather not touch it.*

It needs a change for this model. Requests to Claude Haiku 5.5 should omit all three sampling parameters: `temperature`, `top_p` and `top_k`. Have the wrapper leave them out when the model is `claude-haiku-5-5`:

```json
{
  "model": "claude-haiku-5-5",
  "max_tokens": 16000,
  "messages": [{ "role": "user", "content": "..." }]
}
```

Guide Claude Haiku 5.5's behavior through prompting instead. Whatever you hoped those values would achieve, such as a consistent style or more varied suggestions, describe it in the prompt.